OpenAI Ads by Markifact is a plugin listed in the Claude marketplace. It lets a user create, manage and report on OpenAI Ads, meaning the ads that appear in ChatGPT, from within Claude. The listing sums this up in one line, "Create, manage and report on OpenAI Ads in Claude," and offers an "Add to Claude" button for adding the plugin.